A human developer allowed to write HTML, CSS and JS only in a single file would be expected to produce very basic frontends. Anthropic reasoned from that comparison, in an article of November 12, 2025, and hypothesized that instructions to use richer tooling would let Claude generate more impressive frontend artifacts (the interactive content shown beside a claude.ai chat). The result was a skill that has Claude use a computer to build with several files and with technologies like React, Tailwind CSS and shadcn/ui. Its name is web-artifacts-builder.